To save time, an online retailer's backend lead wants to set up a stripped-down copy of the checkout service for AI security testing, leaving out the message queue and the login gateway in front. Is a simplified copy good enough?

Anthropic's May 27, 2026 guide "Using LLMs to secure source code" says the sandbox, the isolated environment where the target runs, must be faithful enough to production, and shortcuts err in two directions. Excluding dependencies, like a queue or datastore, can lead to under-reporting bugs that may exist in production. Ignoring production defenses, like a WAF (web application firewall) or auth gateway, leads the model to report unexploitable findings that the production environment already mitigates.

Her plan makes both mistakes at once. Keeping the queue guards against missed bugs, and keeping the gateway avoids reports of problems it already blocks.